**Pine Labs Payments Assistant: purpose, audience and access**

Pine Labs Payments Assistant is a plugin in the Claude marketplace that links Claude to a Pine Labs merchant account. After the connection is made, a user can put questions about payments data to Claude in ordinary language and get direct answers without moving from one dashboard to another. The data it covers includes orders, transactions, settlements, subscriptions and success rates. The plugin also offers integration help to developers who are building on Pine Labs.

Its marketplace listing names three groups of intended users: merchants, finance and operations teams, and developers integrating Pine Labs.

Access is granted through OAuth. In practice, the user signs in with Pine Labs credentials, and Claude's view is limited to the accounts that the user has authorised. Data from any other account stays out of reach.

The listing also sets out what the tools are permitted to do. The tools for payments, settlements, subscriptions and reporting are read-only, which means that they retrieve data and explain it but do not change it. The listing states the limit in one sentence: "No tool in this connector can move funds, issue refunds, or modify your account." A user can therefore ask to see the refunds recorded over a range of dates, but cannot have the plugin issue a new refund.